An automation that already runs under a service account may be able to manage Claude Platform workspaces with that account's key, provided the key is scoped to the organization and not to one workspace. It can then do whatever the service account is permitted to do. An organization-scoped personal key behaves likewise for its user. The Admin API's other accepted options are an `org:admin` access token and a Console Admin API key. Deployments on Claude Models on Google Cloud (Anthropic managed) or Claude Platform on AWS substitute their platform's own credentials and base URL.